**How to keep Claude Mythos 5 model IDs in one Python module**

A verified organization that reaches Claude Mythos 5 through more than one platform needs the right model ID, the string that names the model, for each of them. This procedure stores the IDs in a single Python file and records where to check them.

**1. List the IDs by platform.** Amazon Bedrock is the only one of the five platforms whose ID carries a prefix.

```python
MYTHOS_5_IDS = {
    "Claude API": "claude-mythos-5",
    "Amazon Bedrock": "anthropic.claude-mythos-5",
    "Claude Models on Google Cloud (Google managed)": "claude-mythos-5",
    "Microsoft Foundry": "claude-mythos-5",
    "Claude Models on Google Cloud (Anthropic managed)": "claude-mythos-5",
}
```

**2. Learn the naming rules before editing the strings.** Anyone unsure how model IDs, aliases, and pinned snapshots work should read "Model IDs and versioning" (https://platform.claude.com/docs/en/about-claude/models/model-ids-and-versions) instead of guessing from the shape of an ID.

**3. Confirm the model's status.** Claude Mythos 5 is listed as "Active (verification required)", so a correct ID does not by itself grant access; the organization must be verified through one of Anthropic's verification programs. The status of any Claude model can be looked up at https://platform.claude.com/docs/en/about-claude/model-deprecations, the "Model deprecations" page.

**4. Record the retirement commitment.** That same page states the retirement commitments for all Claude models. The commitment for Claude Mythos 5 sets an earliest date, so the comment should keep the words "not sooner than".

```python
# Claude Mythos 5 retirement: not sooner than June 9, 2027.
# Status: https://platform.claude.com/docs/en/about-claude/model-deprecations
```

**5. Name the successor.** Claude Mythos 5.2 is the current Mythos model, and a migration guide describes what changes when moving to it from Claude Mythos 5.